**I've been telling my team that Claude's structured outputs enforce every rule written in the schema, so downstream checks are redundant. A colleague disagrees. Who's right?**

Your colleague is. The Claude API makes the response follow the structure of your schema, but two kinds of rules go unenforced: string lengths and some nonstandard keywords. If an SMS notification body has to stay short, for example, a length limit in the schema doesn't guarantee that the value Claude returns respects it, so your code needs to measure the string.

This gap exists in both parts of structured outputs. It applies to JSON outputs, which you configure with `output_config.format`, and to the inputs of strict tools, which you enable with `strict: true`. Keep validation for those values on either path.